Carla, who builds internal tools at a logistics firm, set her Claude Desktop Code tab session to Bypass permissions so that Claude could work while she attended a meeting. She returned to find it waiting for approval on the company's intranet dashboard.

Nothing is misconfigured. In the Browser pane, Desktop's built-in browser, the permission card for an unapproved external site normally appears only outside Auto and Bypass permissions modes. Financial, high-risk and internal company sites are the exception: on those, Claude might ask for your approval even in Auto and Bypass permissions modes, sometimes for each action.

When a task touches such a site, Carla should plan to stay nearby and answer the requests. Her local dev servers and project files don't need approval.